The OAuth scope `org:admin` reaches the whole Claude organization, and the Workload Identity Federation (WIF) endpoints of the Admin API, which require it on every request's bearer token, ignore any workspace binding. Anthropic grants it only to users and service accounts with the admin role. How the token was obtained decides its permissions. One from your own login acts as a user. One obtained through federation acts as a service account, and it cannot perform every WIF management operation.